Requests from an end customer who applied to Anthropic for zero data retention (ZDR) belong in the vendor's 30-day retention workspace for as long as approval is unconfirmed. Two results on the Claude API count as unconfirmed: the customer's user profile carries no data retention exemption status, or it carries a value that isn't `active`. In both cases the response supplies no reason, so the vendor has to look for the cause elsewhere.